**Does empty thinking text mean the migration failed?**

A tutoring tool built on the Claude API lets students expand a panel containing the model's thinking. After its requests switch to adaptive thinking and to Claude Opus 5.6, the panel has nothing in it. The cause is a model default: starting with Claude 4.7, thinking text is empty unless the request asks for it. To fill the panel on these models, the developer sets `display` to `"summarized"`.